**Scoping memo: an admin screen for Managed Agents vaults**

We estimated the work for an admin screen over our vaults in Claude Managed Agents. Vaults are a beta feature in which Anthropic manages stored credentials on our behalf, and a credential is one secret within a vault.

**Reuse.** Most of the interface can be built once. Vaults and credentials offer the same six operations: create, list, get, update, delete and archive. One table-and-form component can serve both levels. The only extra is on the credential side, where McpOauthValidate validates an MCP OAuth credential, and that becomes one additional button on OAuth rows.

**The vault detail view.** A single URL backs three of its controls, and the HTTP method selects the behavior:

```
GET    /v1/vaults/{vault_id}
POST   /v1/vaults/{vault_id}
DELETE /v1/vaults/{vault_id}
```

Opening the view calls the `GET` (GetVault) for the vault's details. Save calls the `POST` (UpdateVault). The delete control calls `DELETE` (DeleteVault). Our shared form component needs to be told that saving an existing vault uses `POST`.

**Credential types.** The first mockup assumed every row was an MCP login. Vaults also hold `environment_variable` credentials, which are substituted into outbound requests at egress, so the type column needs a label for them, and the validate button stays off those rows.

**Backend.** The screen's server will call the API over raw HTTP, so it sets its own headers: `anthropic-beta: managed-agents-2026-04-01`, an `anthropic-version` such as `2026-10-21`, and our API key in `x-api-key` or as `Authorization: Bearer <key>`. Switching to the SDK's `client.beta.vaults.*` methods would add the beta header automatically.